Lucía, a data engineer, syncs her organization's Claude activity into a warehouse. She keeps her own counter for how often admins revise a shared starting point for usage analyses, and the counter drifts whenever her job misses a run.

The Compliance API supplies the number. The starting point is a Smart Reports template, which reports on the organization's usage can be started from. When an organization admin saves changes to one, `GET /v1/compliance/activities` returns a `claude_insights_report_template_updated` activity. It carries `template_id` and a required `version` number. `version` is the template's version after that save. The first save is version 1, and each later save adds one.

```json
{
  "type": "claude_insights_report_template_updated",
  "template_id": "itpl_01HX...",
  "version": 3
}
```

This excerpt marks the template's third save overall, counting the first one. Lucía drops her counter and stores `version` directly.